**Support thread: my C# dashboard crashes when it reads a session**

**Question.** I maintain a C# dashboard that lists Claude Managed Agents sessions started by other teams and shows whether each one has async tools, the feature that lets an agent keep working while tool calls run. It reads `async_tools` from the session response. That worked until one team pointed it at their self-hosted Claude Managed Agents server, and now the read throws. What is wrong?

**Answer.** Reading `async_tools` is the right way to learn how a session that you didn't create was set up. The exception is the self-hosted server, which leaves the field out of its session responses. The C# SDK throws an error when you read the field there, and so do the Java and PHP SDKs. Skip the read for sessions on that server.

**Follow-up.** Should that team turn the feature on so that the field appears?

**Answer.** No. A self-hosted Claude Managed Agents server is one of three platform or model situations in which async tools stay off. The other two are Amazon Bedrock and a model that doesn't support them. Check which kind of self-hosting a team means, because a self-hosted sandbox is a different thing from a self-hosted server.

**Follow-up.** What values should the dashboard expect elsewhere?

**Answer.** The value is an object. `{"type": "enabled"}` means on. `{"type": "disabled"}` means off, and it is also what a session gets when its creator omitted the field. A creator can't send `null`, because the API answers that with a 400.

**Follow-up.** A colleague's build has no such field at all.

**Answer.** Older SDK versions don't have it, and neither do older versions of the `ant` CLI. Move to the latest version. A team whose tool calls are served by `EnvironmentWorker` or the session tool runner must update that component too before using async tools.